**Why a new project needs a Docker rebuild in the long-horizon coding agent demo**

Because prompts are baked into the Docker image, a newly generated plan at `prompts/{name}/BUILD_PLAN.md` calls for rebuilding that image before launch. Apart from that reason for the rebuild, launching follows the same steps used to deploy the Canopy demo app, with the project's name passed as `PROJECT_NAME={name}`. The runtime update, for instance, becomes:

```bash
make update-runtime-env PROJECT_NAME={name}
```

These instructions are the deploy-and-launch step of the new-project path in CLAUDE.md, the Claude Code context file of Anthropic's archived riv2025-long-horizon-coding-agent-demo repository.